**Telling the agent not to proceed from a Python Agent SDK hook**

To signal from a hook callback that execution should not proceed, return `continue_` set to `False` and put an explanatory message in `stopReason`. Leaving `continue_` out means proceeding, since its default is `True`. Setting `suppressOutput` changes nothing, so code should not rely on it. In the Claude Agent SDK for Python, these three optional keys are the control fields of `SyncHookJSONOutput`.

```python
async def halt(input_data, tool_use_id, context):
    return {
        "continue_": False,
        "stopReason": "Stopped by hook",
    }
```